Priya is building a scheduling assistant on the Claude API and wants it to keep notes between chats. She assumes the notes are saved somewhere automatically and cannot find where.

What she needs is the Claude memory tool, type `memory_20250818`, and it runs on her side. The tool is client-side: Claude issues tool calls such as "create this file", and Priya's application carries them out and decides where the files are stored. In the Python SDK she adds it to a `client.beta.messages.create` request like this:

```python
tools=[{"type": "memory_20250818", "name": "memory"}]
```

Because her code executes the file operations, it must always validate the paths that Claude sends. Path validation prevents directory traversal attacks, in which a crafted path reaches files outside the intended directory. The Claude Cookbook memory tutorial (for Claude Sonnet 4.6, May 22, 2025) described memory as in beta.